`compact-2026-09-04` is the beta for compaction on demand, which supported Claude models offer through the InvokeModel API on Amazon Bedrock's `bedrock-runtime` endpoint. A request that asks for a summary gets a response holding one `compaction` content block. Sending the beta once is not sufficient: every later request that includes that block needs `compact-2026-09-04` too, sent in the same manner as on the summary request.